An HR-policy chatbot sends a long, stable handbook prefix with every request, and in production most of it is read from the prompt cache. During a comparison of Claude models and effort levels, every candidate looks far more expensive than today's bill, which alarms the team.

The readings are cache-cold. The prompt cache is per-model, and on the Messages API the top-level effort shapes the rendered prompt, so the model × effort combinations (cells) in a cost walk cannot be counted on to share cache. Production cost will be lower than walk cost by the cache rate. The team has two fixes: warm each cell before taking its cost reading, or keep the cold readings and annotate them as cache-cold so that nobody sets them beside a warm production bill.